Subagents, skills, agent teams and workflows can each run a multi-step task in Claude Code, and they differ in who holds the plan. With subagents (workers Claude spawns), Claude decides what runs next turn by turn. With skills (instructions Claude follows), Claude decides by following the prompt. In an agent team, where a lead agent supervises peer sessions, the lead decides turn by turn. In a workflow, the script decides. Workflows are offered on paid plans (Pro enables them in `/config`), Anthropic API access, Amazon Bedrock, Google Cloud's Agent Platform and Microsoft Foundry.